An investor doing background reading on AI search startups wants to hear, in an insider's own words, what combination of technology a company credited for serving both its non-paying and its paying audience.

Perplexity's infrastructure engineer Aarash Heydari named it in Anthropic's customer story. Perplexity is a conversational answer engine that integrates large language models with information on the internet. Heydari stated the aim first: "Our goal is to consistently deliver an exceptional question-answering service to our users." Then came the combination: "By integrating Anthropic's most advanced Claude models with our RAG system, we've found a winning formula that helps us meet the needs of our free and paid users." The Claude models in that story were Claude 3.5 Sonnet, Claude 3 Opus and Claude 3 Haiku, and "winning formula" is Heydari's own phrase.